Reviewing a student's draft on a family law matter, an adjunct supervisor wants to tell which parts the student did and which parts the AI did. She also can't recall how much help this practice area allows.

The `memo` skill in Anthropic's Claude for Law School Clinics plugin (legal-clinic, in anthropics/claude-for-legal) requires a disclosure line for this. The skill has three pedagogy postures, `assist`, `guide` and `teach`, which set how much of the memo work falls to the student. Whatever the posture, the output always includes:

```
**Pedagogy mode: [assist/guide/teach]** — set by your supervisor's guide. This means I [description of what the student did vs what the skill did].
```

The first bracket names the posture in effect. The second describes the division of work, so she can read that line before assessing the memo.